Each turn of a long chat with Claude resends the earlier conversation, and processing that history again on every call adds cost and delay. The Claude API can store such content once and retrieve it on later calls at a fraction of the standard input price. The first storage is billed as a cache write and every later retrieval as a cache read, or hit, each calculated from the base input price of the model in use, with the read rate varying between models. This feature is prompt caching, and it also suits documents and large system prompts.